Before upgrading self-hosted Claude Managed Agents from 0.17.0 or earlier, compare how each coordinator and its subagents refer to the skills that they share. Releases after 0.17.0 began refusing to start sessions on a mismatch. Writing the newest number in one agent and `latest` in another is treated as a mismatch too. The repair has two parts: settle on one skill version value everywhere, and update the coordinator so that it points to the changed subagents.